The reply-to-reviews skill belongs to Review Replies for Etsy, a plugin in the Claude marketplace. It drafts public replies to Etsy reviews, written in the seller's voice and in the buyer's language. The plugin's listing says it applies when a seller wants to answer, respond to or thank for reviews, and also when a seller asks for a reply to a review they have pasted in.